Henrik manages endpoints for a state licensing board and is drafting separate blocking plans for the browser, the desktop app, and the developers' terminal tools. He worries that a limit on outside accounts in Claude for Government would cover only the website.

Tenant restrictions use a single check for all of them. Once the board's proxy injects the `Anthropic-Allowed-Tenant-Ids` header listing permitted tenants, the check covers every way a user can reach Claude for Government:

* The web application, including the tenant and organization admin portals
* The desktop application
* Claude Code
* The Claude for Microsoft 365 add-ins
* Direct API calls
* SCIM directory provisioning, the Compliance API, and the Analytics API

Henrik's remaining job is routing. Each of these is restricted only when its requests pass through the proxy, since a request with no header is unrestricted.